**Q: For Zoom Contact Center, I assume listing a team's agents and listing its supervisors each need their own OAuth scope. Right?**

No, one scope covers both. According to `granular-scopes.md`, the OAuth scope reference in the Zoom plugin from Anthropic's knowledge-work-plugins repository, every read endpoint in the Contact Center Teams API uses `contact_center:read:team:admin`. Six endpoints share it:

- Get a team
- List teams
- List team's parent teams
- List a team's child teams
- List team agents
- List team supervisors

An app that fetches a team, walks up to its parents or down to its children, and reads who works in it therefore needs only that one read scope for those calls.